Each recording in a birdwatching app gets a one-line caption from Claude Opus 5.5, something like "robin, heard at dawn near the pond". The Go developer sees little to deliberate over and reaches for an off switch:

```go
Thinking: anthropic.ThinkingConfigParamUnion{OfDisabled: &anthropic.ThinkingConfigDisabledParam{}},
```

The Claude API answers with a 400, and changing the effort level alongside it makes no difference. Claude Opus 5.5, Claude Opus 5.6 and Claude Sonnet 5.6 always think, and `OfDisabled` is refused on them at every effort.

What these models offer is control over depth. In the Anthropic Go SDK that control is `Effort`, set under `OutputConfig`, and it defaults to `medium` on all three. For the captions, the developer deletes the `Thinking` line from `anthropic.MessageNewParams` and lowers `Effort` to get shallower thinking.